A volunteer who builds the catalogue assistant for a public library has collected prompt tips from forums and old blog posts, and cannot tell which ones still hold. Anthropic's "Prompting best practices" guide replaces that pile. It is the prompt engineering reference for current Claude models, including Claude 4.6 and later models and Claude Haiku 4.5.

The guide has three parts. Model-specific guidance shows where a single model behaves differently and what to change in a prompt. General techniques cover general principles, output and formatting, tool use, thinking, agentic systems, and capability-specific tips. Migration considerations explain what to change in prompts written for earlier generations, which suits tips gathered years ago.

Two related questions are answered elsewhere. Comparing model capabilities belongs to the Models overview, and API changes between models belong to the Migration guides.